**Answering Zoom's webhook challenge**

Zoom insists that a webhook endpoint be validated, so the server has to respond to a challenge. The reply is a JSON object with two fields. `plainToken` echoes the token found in the request's `payload`, and `encryptedToken` is a hex HMAC-SHA256 digest of that token made with the webhook secret:

```javascript
const hashForValidate = crypto
  .createHmac('sha256', ZOOM_WEBHOOK_SECRET)
  .update(req.body.payload.plainToken)
  .digest('hex');
```

As the testing guide in the Zoom plugin for Claude shows, a handler recognizes the challenge when `req.body.event` equals `endpoint.url_validation`.